**Q: `/plugin` says "1 mod active · first-mod", so that's the only mod running in my Claude Code session, right?**

Not necessarily. The `mods active` line under the tabs leaves out built-in mods. Some of Claude Code's own features, such as `/diff`, are implemented as mods, which are plugins whose handlers run inside Claude Code when events happen.

To see the built-in mods your session has, run `/plugin` at the Claude Code prompt and open the **Built-in** tab. On versions before v2.1.333, look in the **Installed** tab instead. On the **Built-in** tab you can search by names such as `cc-plugin-diff` or `cc-plugin-agents-md`, and you can open a plugin's details to read what it does.